Being in plan mode is one reason that Claude Code's pull request commands, `/ship` and `/steward`, decline to begin, and the remedy is to exit plan mode and retype the command. It is only one case among those that share a prefix, so read the remainder of the message to learn what needs checking. The prefix is `/ship didn't start:` or `/steward didn't start:`.